**A pairing session over a stuck MCP tunnel upgrade**

Two engineers look at a Helm install of a Claude Enterprise MCP tunnel, named `mcp-tunnel`, whose rollout hasn't finished.

"Connectors still work," the newer one says. "Can this wait until Monday?"

"No. What's serving now is the old pods, and that lasts only until they restart. We fix it now. What's the status of a new pod?"

"`Init:0/1`. Should I run the tunnel client's `doctor` command in it?"

"Not on a pod that isn't `Running`. Those are handled as an unfinished rollout, by status. On Docker Compose, a stopped container would mean reading `docker compose logs tunnel-client` and looking the message up in the tunnel client errors. For `Init:0/1`, see whether the server certificate's Secret or one of its keys is missing. If so, we run setup again or create `tunnel-tls` again."

"Is that the only status about Secrets?"

"`CreateContainerConfigError` is the other. There you verify that `tunnel.connectTokenSecret` names a Secret with a `connect-token` key."

"And the other `Init:` statuses?"

"`Init:Error` and `Init:CrashLoopBackOff` send you to the `check` container."

```bash
kubectl -n mcp-tunnel logs <pod> -c check
```

"A certificate error in that log means going through the causes of `tls handshake failed`. With any other error, correct the value it names and apply the change."

"Suppose it just says `Pending`."

"A rollout adds a pod, so check that the cluster has room for it. And for a status with no fix of its own, run `kubectl -n mcp-tunnel describe pod <pod>`, correct whatever it names, and apply the change afterward."

"Does all of this hold for a research preview tunnel?"

"Only on release 3.0.0 or later."